`query()` in the Python Claude Agent SDK creates a stateless, single-turn agent interaction. Stateless means that every call stands alone: it keeps no conversation memory and receives no context from earlier queries. Within one call the agent can still use its tools several times, for example running multiple web searches, but nothing carries over to the next call. The function is imported like this:

```python
from claude_agent_sdk import ClaudeAgentOptions, query
```